**Besides the image line, what does the `cloudflared` service need in a local MCP tunnel Compose file?**

Four settings. In the MCP tunnels quickstart for Claude Platform (research preview), `cloudflared` is the container that runs alongside the proxy to form the tunnel stack, and it is defined with:

```yaml
command: tunnel --no-autoupdate run --url http://localhost:8080
environment:
  - TUNNEL_TOKEN
network_mode: "service:mcp-proxy"
restart: unless-stopped
```

`TUNNEL_TOKEN` is the variable you set earlier in your shell to the **Token** copied from the Claude Console. `network_mode` names the proxy service, `mcp-proxy`. The 8080 in the `--url` value is the same port that `config/mcp-proxy.yaml` gives the proxy with `listen_addr: ":8080"`.